The privacy and GRC (governance, risk and compliance) analyst at Cyera pointed a Claude agent at his own back catalog of published material, according to Anthropic's Cyera case study. Whenever he publishes something new, the agent scans everything he has ever posted in the domain, flags what newer policies have invalidated, and opens tickets assigned to him. He had gotten to this cleanup maybe once a month; with the agent, it moved to running every week.